**Should I write a special system prompt for the compaction request?**

*My instinct is to swap in "You are a summarizer", turn thinking off and tidy up the messages first.*

Leave all of that as it was. For on-demand compaction on the Claude API (beta `compact-2026-09-04`), start from a request you already sent: exactly the same `messages`, the conversation's model, and the same `system`, `tools` and `thinking` settings. Add `"compaction": {"type": "summarize"}` and a `max_tokens` large enough for a summary. To steer the summary, use compaction's custom `instructions`, which replace the server's summarization prompt. The `compact-2026-09-04` beta header belongs on this request and on every later request that carries the resulting `compaction` block. A few fields, such as `stop_sequences` and `output_config.format`, must be removed because the API rejects them here.